A brewery's inventory assistant was prototyped in a Claude workspace with a test encryption key attached. Launch is near, and the developer plans to swap in the company's permanent key while keeping the same workspace. The attempt returns:

```text
This workspace already has a different external key attached.
```

Swapping isn't possible. Once a Claude workspace has a customer-managed encryption key (CMEK), that key can't be replaced, and repeating the attempt with the permanent key meets the same rule.

To use the permanent key, the developer creates a new workspace and attaches the key there. The new workspace must retain data, because a CMEK key can be attached only to a workspace that does.